`client.beta.sessions.events` is the namespace in the TypeScript SDK that holds both calls needed to reconnect to a Claude Managed Agents session. Each takes the session ID, and they are used differently. `stream(session.id)` is awaited and gives the live event stream. `list(session.id)` is iterated with `for await` and yields the full event history.

```ts
const stream = await client.beta.sessions.events.stream(session.id)

for await (const event of client.beta.sessions.events.list(session.id)) {
  if (!event.processed_at) continue
  seenEventIds.add(event.id)
  handle(event)
}
```

Here `seenEventIds` is a `Set<string>` used for deduplication, and `handle` is the application's own function.